**Answering Claude's multiple-choice questions from a Claude Code hook**

To have a script respond to the multiple-choice questions that Claude Code's `AskUserQuestion` tool would show the user, write a `PreToolUse` hook that allows the call and returns a rewritten input. An `"allow"` decision is not enough alone for this tool; it must come paired with `updatedInput`, which keeps the unchanged fields and adds a mapping from each question's text to the chosen option's label. Where several options are selected for one question, commas separate their labels. That mapping is the optional `answers` field:

```json
{"answers": {"Which framework?": "React"}}
```